**Reviewing a teammate's config change for self-hosted Claude Managed Agents. They added `allowed_step_up_scopes` to an authorization server entry. How far does that reach?**

Further than a single agent or server. In an entry of `agent_identity.wag.authorization_servers` (the OAuth authorization servers used for workload authorization grants), `allowed_step_up_scopes` lists values outside the credential's scope that an MCP server may ask for by returning an `insufficient_scope` error.

Provided the authorization server permits it, every MCP server under that entry can then add those values to the token of any agent, and no person approves the addition. So review each listed value as something any of those MCP servers can obtain. The field has no default, so it lists nothing until someone sets it.